`org_user_viewed`, `org_users_listed`, `org_invite_viewed`, `org_invites_listed` and `org_members_exported` are Compliance API activity types that log access to membership data. The two `viewed` types record that one organization user or one organization invite was viewed. The two `listed` types record that the organization's users or invites were listed. `org_members_exported` records that the members list was exported as CSV. They are returned by `GET /v1/compliance/activities`.